Set up the bucket and grant Anthropic access to it before applying a Terraform configuration that creates External Storage. The order matters because Anthropic checks the bucket at activation, and a create includes activation. A failed check makes the apply fail with the failed checks displayed, after which the following apply replaces the storage. This is how the Anthropic Terraform provider handles a new `anthropic_beta_external_storage` resource.